Tomasz installed the Diversion plugin for Claude Code last week, expecting his sessions to be tied to his commits so that teammates could later ask why he changed the physics code. He worked all week without touching the plugin's settings, so his sessions were not being recorded.

The cause is a default setting. In the Diversion plugin, which links Claude Code conversations to commits in Diversion and synced Git repositories, session recording is off until the user switches it on. Three steps enable it. First, run the configuration command inside Claude Code:

```
/plugin configure diversion@diversion
```

Next, turn on the option labeled "Record sessions". Finally, restart Claude Code. The restart is part of the procedure, so Tomasz should not skip it.